**Logging every edit without filling the chat**

Noah wants a running log of the files changed during his Claude Code sessions, to help write his weekly update. His workaround is asking Claude to append a line after each edit, which clutters the conversation.

A hook does the job without the clutter. Hooks are actions, such as a shell command, that Claude Code runs at lifecycle events. They execute outside the main conversation and load nothing into context by default, so the context cost is zero. This makes them ideal for side effects like logging and linting that don't need to affect Claude's context.

The exception is output. If a hook returns output that gets added as messages to the conversation, that output does use context. Noah's logging hook can return none, whereas a `PostToolUse` linter hook that sends errors to Claude spends some context on purpose.